**Matching a Claude tool span to the request for the tool**

A developer reading an OpenTelemetry trace often needs to connect a tool span back to the moment the tool was asked for. With the Claude Messages API, the model asks in a `tool_use`, `server_tool_use` or `mcp_tool_use` block, and that block's `id` is copied to the span. In a Managed Agents session, the agent's request is an `agent.tool_use`, `agent.mcp_tool_use` or `agent.custom_tool_use` event, so the span records the event's ID. In both products the attribute that holds this link is `gen_ai.tool.call.id`.